**Decision guide: do you need a Claude Code mod?**

Claude Code can be extended with settings hooks (shell commands, HTTP requests, or prompts configured in a settings file), skills, status lines, and MCP servers. All four work from outside Claude Code: each runs a script or hands Claude text or tools. A mod, which is a plugin of JavaScript or TypeScript event handlers, runs inside Claude Code and can therefore do things those four can't.

*Start with the alternatives.* When a settings hook, a skill, or an MCP server already does the job, compare it with a mod before writing one.

*Choose a mod when the need is one of these:*

- **New interface.** You want a pane beside the transcript or a band above the prompt, with tabs, buttons, and text fields that people can use.
- **A different look for existing parts.** A mod can replace or restyle what Claude Code draws itself, such as the spinner or a tool call's row.
- **Control over a tool call or request.** A mod can hold a tool call while it asks the user a question, answer a call without running the tool, or route one request to a different model.
- **An instant command.** A mod's `/command` runs its function at once, with no Claude turn, even while Claude is working.

*Then pick a route.* Some of Claude Code's own features, `/diff` among them, are already mods. Otherwise, describe what you want in a Claude Code session and Claude writes the mod, write it yourself to learn how the code works, or install one. An installed mod runs with your permissions, so take it only from an author and marketplace you trust.